Before asking for a birthday GIF for the office Slack, Keiko, an accountant, wonders whether there is a catalog of ready-made characters and animations to choose from. Anthropic's slack-gif-creator skill, a folder of instructions and utilities that Claude loads for Slack GIFs, has no such catalog.

The skill provides three things. Its knowledge covers Slack's requirements and animation concepts. Its utilities are GIFBuilder, validators and easing functions. Its flexibility lies in writing the animation logic with PIL primitives, the basic drawing shapes such as ellipses, polygons, lines and rectangles.

Three things are left out. There are no rigid animation templates or pre-made functions. Emoji font rendering is excluded because it is unreliable across platforms. No library of pre-packaged graphics is built in. Keiko's cake would be drawn from shapes, unless she uploads an image of her own.